Posting a session's events and reading or writing its attached memory stores from a self-hosted Claude Managed Agents sandbox rely on a credential that belongs to that one session. Unlike the environment key, which a developer generates in the Console, this one has no creation step on your side. Anthropic delivers it on the work item your worker claims from the queue. It is the work item's `secret`, known in the environment as `ANTHROPIC_WORK_SECRET`.